The role **Key Vault Crypto Service Encryption User** is what you assign to Anthropic's application, `anthropic-cmek-client-us`, when an Azure Key Vault key becomes a customer-managed encryption key (CMEK) for Claude Platform or Claude Enterprise. With the role, the application can read the key's metadata, and it can use the key to wrap and unwrap other keys. The application itself requests no Microsoft Graph permissions.